A cycling-news digest written in C# needs Claude to pull in current race results. The developer maintains a fragile scraper for this, and one customer runs the same product on Vertex.

Web search on Claude Platform is a non-beta tool, used through `client.Messages.*` in the Anthropic C# SDK. The right class depends on the model and the platform. `WebSearchTool20260318` is a variant with dynamic filtering, meant for Claude 4.6 and later models, Fable and Mythos included. Older models, Vertex, and Foundry deployments hosted on Azure use `WebSearchTool20250305()` instead.

```csharp
// Claude 4.6 and later, including Fable and Mythos
Tools = [new ToolUnion(new WebSearchTool20260318())],

// older models, Vertex, Foundry deployments hosted on Azure
Tools = [new ToolUnion(new WebSearchTool20250305())],
```

The digest picks the first line for its Claude 4.6 or later setup and the second for the Vertex customer.